Fitting a single caption to each channel is something a user can request when posting to several connected accounts, such as Threads, LinkedIn and Bluesky. The adapted version is written by an AI model, a point that the Claude marketplace listing of the plugin discloses. The request goes to Hermoso, and the plugin is Hermoso Social Scheduler.